**Do I need to write routing logic that maps user messages to the right tool before calling the Claude API?**

That choice belongs to Claude. Tool use is a contract with two sides. Your side is to specify which operations exist and what shape their inputs and outputs take. Claude's side is to determine, from the conversation, when to call an operation and how.

What remains for you resembles integrating any typed interface: define the schema, handle the callback when Claude requests a tool, and return a result. If you offer an order-lookup tool and a refund tool, you describe both, and Claude selects between them based on what the user says. The difference from a classical API is that the caller is a language model.